**Q: Trailing slash on `/list-services` in the Claude Tag gateway sample: redirect or error?**

Neither. In the Claude Tag Custom Gateway sample (anthropics/claude-tag-wif-gateway-sample), the discovery route `/list-services` and the proxy route `/services/{name}` answer directly, with or without a trailing slash. A call to `/list-services/` is served just as a call to `/list-services` is.

Skipping the redirect is deliberate. A redirect would name the address that the gateway itself sees, and that address can differ from the one the agent called. The gateway therefore sends no redirect for a slash.